**Decision guide: does this watch message need you?**

During a watch, the ongoing work on a pull request that Claude Code's `/ship` or `/steward` starts, some lines in the session are routine and others ask for action.

**Carry on working** if you see `Claude resuming /loop wakeup` or `/steward --tend`. Claude Code enters these itself when Claude checks the pull request.

**Look for what refused a step** if you see `Not run · permission denied` or `Claude Code did not run this`. One of the watch's limits, which Claude refers to as "the fence", or one of your rules or hooks turned down something that Claude tried. An ended watch produces the same message, so consider whether the watch is still running.

**Read something yourself** if a line looks like `1 comment not read (no write access, or a bot that you haven't named)`. Claude skipped that comment. Follow the link in the message, and if the comment is right, tell Claude what to change. To have Claude read comments from a bot, or from a reviewer in a private bitbucket.org or Azure DevOps repository, add that reviewer or review bot.

**Choose between the watch and the background** if pressing `←` or typing `/background` returns `A watch is on`, `The watch's limits still hold`, or `/ship is still starting` (or its `/steward` equivalent). A session with a watch on can't move to the background. Take the step named in the message first, such as `/steward stop`, which ends the watch.

**Act soon** if the message contains `has stalled`. Claude is no longer checking, and an idle session loses the watch within an hour. When `Fix that first` appears, deal with the error above it. Restart by typing the command in the message, for example `/steward 41`.